**Duplicate registrations and `GET /v1/organizations/external_storage`**

`GET /v1/organizations/external_storage` returns a list of External Storage records through the Claude Admin API. Each record is Anthropic's entry for a bucket used by customer-owned storage in Enterprise Frontier Safeguards (EFS), which is in beta. The list matters when a registration is refused as a duplicate: Anthropic does not accept the same bucket a second time, and the earlier record can be found in this list. A raw HTTP request carries these headers:

```http
GET /v1/organizations/external_storage
anthropic-version: 2026-10-21
anthropic-beta: efs-2026-10-01
authorization: Bearer $ANTHROPIC_AUTH_TOKEN
```